A referee receives a machine-assisted proof together with its working files and wants to trace who checked the argument and what exactly they checked. If the proof came from `/math-proof:siege`, the multi-agent skill of the math-proof plugin, the [AUDIT] lines in the claims ledger record this. Each [AUDIT] line is the certification returned by a separate verify query that checked the complete written proof chain, not a sketch or outline. The line must name that query's locator, such as round3_q2. It must also cite the [GOAL] line, which holds the run's headline claim, or a line that the [GOAL] line cites, by ledger id written "entry 12" or "#12". At least one [AUDIT] line has to cite the [GOAL] line itself. The referee can follow each locator to the query behind it.